A code review service runs on claude-opus-5-5. Its team has tested claude-opus-5 and claude-opus-4-8 against their review samples and wants those two, in that order, to take over when a request is declined.

Server-side fallback, a beta Messages API feature that retries refused requests inside the same call, accepts a list in `fallbacks`. The list holds up to three model entries, and the API runs them in order until one answers. In the Python SDK:

```python
client = anthropic.Anthropic()

response = client.beta.messages.create(
    model="claude-opus-5-5",
    max_tokens=1024,
    fallbacks=[
        {"model": "claude-opus-5"},
        {"model": "claude-opus-4-8"},
    ],
    messages=[
        {
            "role": "user",
            "content": "How do I prevent buffer overflows in C?",
        }
    ],
    betas=["server-side-fallback-2026-07-01"],
)
print(response.model)
```

After a refusal from claude-opus-5-5, claude-opus-5 gets the request first, and claude-opus-4-8 follows if it also declines.